# Field guide: telling four kinds of thread apart

Listing the threads of a Claude Managed Agents multiagent session (beta) returns `SessionThread` objects that look alike at first. Each has `id`, `status` (`running`, `idle`, `rescheduling` or `terminated`), `agent`, `parent_thread_id`, `workflow_run_id`, `archived_at`, and optionally `stats` and `usage`. Three of those fields reveal a thread's role.

**The primary thread** has a null `parent_thread_id`, and it is included in the list. Its events are the session-level stream: the coordinator agent's trace, plus subagents' status transitions and cross-thread messages. Individual subagent tool calls are not all shown there, so the per-thread endpoints are the place to see one subagent's full activity.

**A thread for a configured subagent** has a parent, and its `agent` is a resolved snapshot of that agent's config: `id`, `name`, `model`, `system`, `tools`, `skills`, `mcp_servers` and `version`.

**An advisor thread** serves a consultation that an agent makes mid-turn. Its `agent` has just two fields:

```json
{"type": "advisor", "model": ...}
```

Code that reads `agent.name` or `agent.tools` finds nothing here.

**A workflow run's thread** has a non-null `workflow_run_id`, which is null on every other thread.

One more `agent` shape cuts across these roles. When a workflow or the coordinator defines an agent, the thread's `agent` takes the `inline` form. It is the session agent's config with `id`, `version` and `multiagent` left out, and with a `name`, `description` and `system` of its own. Because the coordinator can define such agents too, an inline `agent` does not prove that the thread belongs to a run. Check `workflow_run_id` for that.